Clicks keep landing at (0, 0) in a sheet-music notation app that Claude Sonnet 5.5 operates. The developer finds the cause in her own patch: some click requests arrived with no position, and she had filled the gap with zeros.

Those requests were valid. For the `left_click` member of the computer use tool (`computer_toolset_20260801`), `coordinate` is optional, and a call without it means a click wherever the cursor already is. A Python handler reads the field with `.get` and treats `None` as its own case:

```python
def click(coordinate=None):
    if coordinate is None:
        return "clicked at current cursor"
    x, y = coordinate
    return f"clicked at ({x}, {y})"

click(tool_input.get("coordinate"))
```

This version only returns placeholder text, so she adds the real mouse action to both branches. `tool_input` is the `input` object of Claude's `tool_use` block.